While planning a rollout for a small engineering consultancy, Samuel copies a checklist from an earlier integration. One line says "send the client secret to the vendor," and another asks where the long-lived sign-in credential ends up.

With the remote Microsoft 365 connector for Claude Desktop on 3P, he can delete the first line. Anthropic never holds the tenant's client secrets. Consenting Anthropic's connector app into the Microsoft Entra tenant creates a service principal, and no secret is exchanged.

The second line has a short answer. The user's refresh token, which lets the desktop renew its access without prompting again (the `offline_access` scope), stays encrypted on the user's device, and Anthropic never holds it. What Anthropic's connector service does receive is the desktop's delegated access token on each request. It exchanges that token for a short-lived Microsoft Graph token and persists neither one beyond the request.